**Private** is the visibility to keep on a Claude Code cloud or Remote Control session that contains something recipients shouldn't see. The server does refuse to share sessions in some cases, but that blocking does not catch everything. A session the server permits to be shared can still hold sensitive content, so the sharer needs to check it first.